Dana runs a small web design studio and buys all her clients' domains from Porkbun. She wants her AI assistant to work with that account directly, but she is wary of connecting an unofficial wrapper that someone else built.

The Porkbun plugin, listed in the Claude marketplace, answers that concern: it is the official Porkbun MCP server. An MCP server is the component that offers an assistant a set of tools it can call. This one exposes the Porkbun v3 API as native tools for AI agents, so operations in Porkbun's API appear to the assistant as named tools such as `check_domain` and `list_domains`.

To connect it, Dana opens the listing at https://claude.com/marketplace/plugins/porkbun and uses the "Add to Claude" link.